Two engineers share a spreadsheet-building agent; one works on a Mac and the other on a Linux machine. They want one command that refreshes every calculation in a multi-tab budget and reports anything broken, without each of them configuring an office suite by hand.

The `recalc.py` script, part of the xlsx skill in the excel-demo of the anthropics/claude-agent-sdk-demos repository, covers this. It works on both Linux and macOS. The skill assumes LibreOffice is installed, and on first run the script sets up the LibreOffice macro automatically. It then recalculates all formulas in all sheets, scans all cells for Excel errors such as `#REF!` and `#DIV/0!`, and returns JSON giving detailed error locations and counts. Either engineer runs it the same way:

```bash
python recalc.py output.xlsx
```